For stable results from the legacy Claude Enterprise cost report, keep `ending_at` at or before the data watermark, because time buckets past it are incomplete. The watermark is the time of the newest refresh the request reads. The first page fixes it and subsequent pages repeat it, except when that first page gave null. Null, accompanied by empty `results` in all buckets, signals that no export covers any of the range yet. `GET /v1/organizations/analytics/cost_report` (Claude Enterprise plan, `read:analytics` scope) returns this watermark as `data_refreshed_at`.